Writing a throttle tool for a podcast-transcript service, a developer finds two fields named `id` in each entry of the organization's limits and has to choose one for the update call.

In Claude Platform's Rate Limits API, the Set Workspace Rate Limits endpoint's `rate_limit_id` takes the top-level `id` of the matching entry from the organization endpoint. The `id` nested in the entry's `group` object, which starts with `rlg_`, is the wrong one. This Python SDK example uses Admin API credentials:

```python
client = anthropic.Anthropic()

for entry in client.organization.rate_limits.list(group_type="batch"):
    client.organization.workspaces.rate_limits.update(
        entry.id,  # not entry.group.id
        workspace_id="wrkspc_01JwQvzr7rXLA5AGx3HKfFUJ",
        limits=[{"type": "requests_per_minute", "value": 100}],
    )
```

The workspace list endpoint's entries also carry a `rate_limit_id` field that can be passed. These IDs differ among organizations, so the tool looks them up in each. Claude Platform on AWS doesn't support setting workspace limits.